**Successful negotiation does not guarantee matching extension data**

Suppose a Model Context Protocol (MCP) client was written against one revision of a Beta extension and a server against a later revision that includes a breaking change. Both advertise the same identifier, so negotiation succeeds, yet each may read the other's data incorrectly. Experimental extensions carry the same hazard. For this reason, validating extension data is a MUST for implementations, as SEP-2133 requires and as SEP-3392, Extension Lifecycle, created on 2026-09-25, restates.